**Q: I've got very long reports, sometimes several at once, that need condensing. Does Anthropic's cookbook have anything on that, and on telling whether a summary is any good?**

"Summarization with Claude", a Capabilities guide in the Claude Cookbooks (anthropics/claude-cookbooks), treats both questions. It explores Claude's ability to summarize and synthesize information from multiple sources. The techniques it covers include multi-shot, domain-based, and chunking methods, along with strategies for handling long-form content and multiple documents. The guide also explores how to evaluate summaries, a job that the Capabilities README says "can be a balance of art, subjectivity, and the right approach!"